`CodeExecutionTool20260120Param` and `CodeExecutionTool20260521Param` both exist in the Anthropic Go SDK as versions of the server-executed code execution tool, told apart by their suffixes. The `20260521` version is non-beta. It is used on `client.Messages.New`, and its output comes back as a `BashCodeExecutionToolResultBlock`, although a `CodeExecutionToolResultBlock` can appear instead when another tool in the request lists code execution in its `AllowedCallers`.

```go
v20260120 := &anthropic.CodeExecutionTool20260120Param{}
v20260521 := &anthropic.CodeExecutionTool20260521Param{}
```